A hobbyist programmer has `calc.py` on her laptop and wants a hosted agent to work on it. So far she has been copying the code into her prompt by hand.

Claude Managed Agents takes local files in two steps. A file is first uploaded through the Files API, which returns an object with an ID. That ID is then mounted on a session, the run in which the agent works inside a container. The upload looks like this in the Anthropic Python SDK:

```python
from pathlib import Path
from anthropic import Anthropic

client = Anthropic()
calc_file = client.beta.files.upload(
    file=("calc.py", Path("calc.py").read_bytes(), "text/x-python")
)
print(calc_file.id)
```

The `file` tuple holds the file name, the bytes and the content type. To mount the upload, she lists it in the `resources` argument of `client.beta.sessions.create`:

```python
resources = [{"type": "file", "file_id": calc_file.id, "mount_path": "calc.py"}]
```